**I edited about forty files by hand for the `anthropic` Python 0.x to 1.x move. Surely the leftovers will only surface as runtime crashes in production?**

Most of them can be found well before that. Once 1.x is installed, nearly every call site you overlooked shows up as a type error, because the upgrade mostly removed long-deprecated names and arguments. Run whichever type checker your project has configured (`pyright` or `mypy`, for instance) against the migrated code and work through its output as a cross-check on your edits.

"Nearly every" is not "every", though. Pair the type checker with a repeat of your searches for old 0.x patterns, `python -m compileall -q` over the migrated files, and the test suite if it runs without credentials.